**Q: What skills come with the Streaming Skills Plugin? Names, please.**

The plugin's listing in the Claude plugin marketplace names five Confluent skills:

- `confluent-cloud-cdc-tableflow`, for Change Data Capture pipelines on Confluent Cloud
- `confluent-cloud-flink-sql`, for writing and debugging Flink SQL on Confluent Cloud
- `confluent-cloud-provider-integration`, for setting up and validating a Confluent Cloud provider integration
- `confluent-skill-creator`, for authoring new Confluent-specific skills
- `confluent-skill-reviewer`, for reviewing a Confluent agent skill

The first three deal with work done on Confluent Cloud itself. The last two are about skills: one creates them and the other reviews them against a set of specifications and conventions.